**Worked example: a research assistant panel**

A developer builds a panel on the Claude Agent SDK for TypeScript, at version 0.3.290, where Claude researches a topic with the help of a subagent.

The user asks for a summary of a very long specification page. The WebFetch tool input has had an optional `offset` field since 0.3.290 for reading on through long pages, so the panel displays that field in the tool call whenever it is present.

Halfway through, the user asks, "What have you found so far?" The panel sends this through `askSideQuestion()`. Before 0.3.280, a side question saw only the last completed turn. That release let a question asked mid-turn see the running turn: its prompt, its replies and the tool results finished so far.

A notice is raised while the turn runs. The panel consumes stream-json output, which has included such warnings and notices as `system/informational` messages since 0.3.283; earlier versions dropped them. The developer renders them as a small status line.

Finally, the user opens the subagent's transcript, which the panel loads with `getSubagentMessages()`. During the run, a message had been sent to the subagent. Because version 0.3.285 changed the function to return messages that a subagent read while running, that message appears in the list. The panel's paging logic accounts for it, since `offset` and `limit` count these rows along with the rest.